**Restoring Claude Tag across a whole Enterprise Grid**

An admin who looks on Slack's organization-level admin page for a way to reinstall the Claude app won't find one, because the install option shows up only from within a workspace. To bring Claude Tag back when it has gone quiet across a Slack Enterprise Grid, a Slack org owner or org admin therefore begins by signing into any one of the Grid's workspaces, without uninstalling the current app. From there, they visit https://claude.com/claude-for-slack, select **Add to Slack**, and pick **Install to entire organization**.